**Q: I've been burned by auto-generated reports with made-up totals. How would I check the numbers in the morning plant pulse?**

The morning-plant-pulse skill in the Claude for Manufacturing plugin outputs the structured dataset behind the page, including a figures block. The skill says the block matters most in this chain because nobody is watching the run. Every count on the page, and every count in any list of data problems, is printed from a computation and listed with its filter, and the page quotes the block. Each trend point is in the block as well, along with the records it came from. The skill names the defect to look for: a problem count that does not equal the problems listed under it.